**Q: What's the package to install for Zoom meetings in a web app, and is there a separate one for the embedded view?**

One npm package, `@zoom/meetingsdk`, covers both views of the Zoom Meeting SDK for Web, and npm is the install method that the Zoom plugin's zoom-meeting-sdk-web skill recommends:

```bash
npm install @zoom/meetingsdk --save
```

The import is what changes. Client View, the full-page Zoom interface, uses a named import from the package root. Component View, which embeds a meeting in a container, uses a default import from the `embedded` path:

```javascript
// Client View
import { ZoomMtg } from '@zoom/meetingsdk';

// Component View
import ZoomMtgEmbedded from '@zoom/meetingsdk/embedded';
```